**`inference_data_privacy.transcripts_storage`**

`transcripts_storage` is a read-only attribute under `inference_data_privacy` in the `anthropic_beta_workspace` data source of the Anthropic Terraform provider. It says where copies of the Workspace's transcripts and its cases go. Cases are Anthropic's safety findings about those transcripts. The nested attributes are `external`, `internal` and `none`, and a recent change may not have taken effect yet. Terraform reads it only if `betas` includes `efs-2026-10-01`.

```hcl
data "anthropic_beta_workspace" "example" {
  workspace_id = var.workspace_id
  betas        = ["efs-2026-10-01"]
}

output "transcripts" {
  value = data.anthropic_beta_workspace.example.inference_data_privacy.transcripts_storage
}
```